# How to structure incident response with Claude Managed Agents

Claude Managed Agents, Anthropic's suite of APIs for hosted agents, can take a monitoring alert through to an approved incident summary. Four of its features cover the four stages.

**1. Bring the alert into a session.** Put a custom tool on your back end. When your monitoring stack fires an alert, the custom tool receives the alert payload and sends it into a new session (an individual agent run) as a tool result.

**2. Split the investigation.** Use multi-agent coordination, in which a coordinator agent delegates to specialist agents. In this example, the coordinator receives the alert and hands work to three specialists. Every specialist has its own context window, and all of them work on the same shared file system. When the specialists report back, the coordinator synthesizes their findings into a single incident summary.

**3. Give the coordinator history.** Keep past incidents in a memory store, which an agent reads before starting and writes to when done. The coordinator can check it and flag a pattern, such as "this looks like the DNS resolution issue from two weeks ago that was caused by a misconfigured TTL." The next time a similar alert fires, the agent begins with that context instead of diagnosing from scratch.

**4. Hold the message for approval.** Use a permissions policy so that sensitive actions wait for a human. Before the summary goes to Slack, the policy fires and you see the draft on screen. The message goes out after you approve it.